**I don't want to use an API key just to write tests. Does anthropics/commerce-agents give me anything for testing without credentials?**

It does. The `commerce_common` package in Anthropic's anthropics/commerce-agents repository includes `testing.py`, which exists for credential-free tests. It provides scripted stand-ins for two kinds of client call, the streaming calls and the `create` calls, and it adds a spy memory store. The tests for the `commerce-common` package itself run with this command:

```bash
pytest commerce-common/tests
```

The test tools are pinned in `requirements-dev.txt`.